**My hosted MCP server needs a custom header on requests. Can my MCP Registry listing tell clients to send it?**

Yes. The MCP Registry, which is currently in preview, describes a server in a `server.json` file, and remote servers are listed there under the `remotes` property. Adding a `headers` property to a `remotes` entry instructs MCP clients to send the specific HTTP headers you list:

```json
{
  "type": "streamable-http",
  "url": "https://analytics.example.com/mcp",
  "headers": [
    {
      "name": "X-API-Key",
      "description": "API key for authentication",
      "isRequired": true,
      "isSecret": true
    }
  ]
}
```

The remote server still has to be publicly accessible at the URL you give. Because the Registry is in preview, breaking changes or data resets may occur before general availability.